Splitting an Enterprise Frontier Safeguards (EFS) platform across Google Cloud projects is allowed: one project can call Claude while another holds the buckets and your own encryption key, if you use one. EFS is in beta. In that layout you link both projects in the Verification Portal. Any project that will contain a bucket or a key also needs three services turned on, which a single command handles:

```bash
gcloud services enable \
  storage.googleapis.com cloudkms.googleapis.com iam.googleapis.com \
  --project=BUCKET_PROJECT_ID
```